Claude Code 2.1.277 is the minimum version for reading AGENTS.md in a project that has no CLAUDE.md file. That minimum does not cover every setup. Some setups require Claude Code 2.1.281 or later instead, and Anthropic gives two examples of these: running on Amazon Bedrock, and running with telemetry off.